A wedding photographer uses Claude to plan her travel weeks, and she wonders whether she can add something to it that handles dinner tables in the cities where she works. She does not know what such an add-on would be called or where to look for it.

The Claude marketplace has a listing that fits: Resy, a plugin that can be added to Claude. Its page is at claude.com/marketplace/plugins/resy, and its tagline is "Find and book restaurants instantly." The tagline names both things she wants, finding a restaurant and booking it.

To get the plugin, she goes to that address and selects the "Add to Claude" link on the Resy listing, which opens in a new tab.